**One Slack thread's transcript has no delete button**

Removing the transcript of just one thread Claude worked in isn't possible from Slack or from Claude's admin settings, because no Claude Tag control there works at that level. If a deletion request falls outside what the existing controls handle, the organization contacts its account team or writes to privacy@anthropic.com. Enterprise plan organizations have one more option: deleting sessions individually, keeping in mind a thread can have several, through a beta endpoint of the Compliance API once that API is enabled.